# Troubleshooting: event previews on the Managed Agents stream

These entries cover the preview events `event_start` and `event_delta` in Claude Managed Agents (beta, `anthropic-beta: managed-agents-2026-04-01`), received on `GET /v1/sessions/{session_id}/events/stream`. A preview is an early look at an event still being produced, and the finished event is called the buffered event.

**No previews arrive at all.** Check the URL of this particular connection. Previews go only to connections that set `event_deltas[]`, and only for the event types requested there: `agent.message`, `agent.thinking`, or both by repeating the parameter.

**Previews seen live are missing from event history.** This is expected. Neither `event_start` nor `event_delta` ever appears in a session's history.

**An `agent.thinking` preview opened, but no deltas followed.** Nothing is broken. The previewed type decides what comes next. Thinking previews are start-only: they signal that extended thinking has begun, and the buffered `agent.thinking` event with the same id concludes them. Streams of `content_delta` fragments belong to `agent.message` previews.

**The assembled text is shorter than the final message.** Deltas are best-effort and may stop early. Do not treat the joined fragments as the answer. Wait for the buffered event whose `id` equals the deltas' `event_id` (the same value as `event.id` on `event_start`) and use its content, which is complete.

**A typing indicator never disappears.** The client is probably waiting only for the buffered event. When the model request ends early because of an error or an interrupt, that event is never produced. In that case the request's terminal `span.model_request_end` is what closes the preview, so the client must clear its indicator on that event too.